**Publishing separate hostnames for browsers and for Claude**

One way to let Claude Enterprise reach an authorization server over an MCP tunnel is to edit the authorization server's metadata and the MCP server's `/.well-known/oauth-protected-resource` so that Claude gets a tunnel hostname while browsers get a different hostname. Every application that validates the `issuer` sees that value change, and members may have to reconnect. This approach is called split metadata. Pick it only if both documents are editable, tunnel hostnames in them are acceptable, internal clients don't sign in by reading them, and the server adds no issuer of its own to the post-sign-in redirect; otherwise use Tunnel OAuth configuration.